The `rivet-sdk` skill in the partner-built Zoom plugin for Claude lists five high-level scenarios for Zoom Rivet, a Node.js framework for server-side Zoom integrations. One is a Team Chat slash-command bot combined with Team Chat data API enrichment. Another is a multi-module backend in which the Users, Meetings, Team Chat and Phone modules share one process.